**Q: I assumed Claude Code approves plugins by name. We force-enable one while `allowManagedHooksOnly` is on, so couldn't a developer install a plugin with the same name from somewhere else and get its hooks running?**

No, the name alone isn't what counts. When the managed setting `allowManagedHooksOnly` is `true`, Claude Code compares the full `plugin@marketplace` ID against the plugins force-enabled in managed `enabledPlugins`. An identically named plugin from a different marketplace has a different ID and stays blocked. That matching lets you ship vetted hooks through your organization's marketplace and block everything else.

Mods, which are plugins whose code registers hooks, face one more check. A mod inside a force-enabled plugin loads only when it counts as your organization's mod.